Before the next sprint, the backend lead of a screenplay-feedback service has to sort a list of model names into "try now" and "may not have access". The list mixes Fable and Mythos versions, plus something called Mythos Preview.

Claude Models on Google Cloud (Google managed) lists these Agent Platform model IDs:

| Model | Model ID | Note |
| --- | --- | --- |
| Claude Fable 5.2 | `claude-fable-5-2` | |
| Claude Fable 5.1 | `claude-fable-5-1` | |
| Claude Fable 5 | `claude-fable-5` | |
| Claude Mythos 5.2 | `claude-mythos-5-2` | Limited availability |
| Claude Mythos 5.1 | `claude-mythos-5-1` | Limited availability |
| Claude Mythos 5 | `claude-mythos-5` | Limited availability |

All three Mythos versions belong in the second pile. Claude Mythos Preview goes there too: it is a research preview that this offering provides to invited customers, and Project Glasswing (https://anthropic.com/glasswing) has more information. The Fable versions carry no such label, though the models on offer vary by region.